**The same-set default in eval hill-climbing**

The same-set default says that a hill-climb loop, which reruns a fixed eval on a Claude-powered app after each change, runs an identical case set every round. The set is never silently subset to fit a budget. The rounds, reps and case count behind the approved cost estimate must be what actually runs. Should a later change to reps or the data split push the total above the approved ceiling, mention it before proceeding.